Omitting `session_thread_id` from a `user.interrupt` makes it apply to every non-archived thread of a Claude Managed Agents (beta) multiagent session, the primary thread included. Supplying the field restricts the stop to the named thread. With dynamic workflows on, open runs and their threads are subject to their own interrupt rules. In the Python SDK, the session-wide form looks like this:

```python
client.beta.sessions.events.send(
    session.id,
    events=[{"type": "user.interrupt"}],
)
```